Reference materials are the comparison inputs that the earnings-analysis skill, in Anthropic's financial-services repository, has Claude collect for an earnings update. There are four. The prior quarter's results support quarter-over-quarter (QoQ) comparison. Results for the same quarter of the prior year, 4 quarters ago, support year-over-year (YoY) comparison. Prior estimates, taken from the last earnings update or initiation report, apply if the company was previously covered. Consensus estimates complete the group.